**Q: I don't have a Sheets MCP connected. What has to be set up on my machine for the claude-for-legal tabular-review skill to use the Sheets API directly?**

Two things are required for the Google Sheets API path via ADC (Application Default Credentials), which is the second preference in the Google Sheets output spec of the corporate-legal plugin's tabular-review skill. First, you need to have set up this login:

```
gcloud auth application-default login --enable-gdrive-access
```

Second, the Python package `google-api-python-client` must be available. With both in place, the spec has Claude call `sheets.spreadsheets().create()` to create the spreadsheet and `batchUpdate` to apply formatting. The spec tells Claude to verify write access before relying on it, and the last fallback is CSV files that you import yourself.